Adding or revoking a certificate authority (CA) on a Claude Enterprise MCP tunnel is possible for whoever holds a setup token that has neither expired nor been revoked. The running stack has no use for that token, so it should be revoked the moment setup passes. Ask an Owner to do it in claude.ai, where the tunnel's page has a section called **Setup tokens**.